How can a freshly restarted TypeScript process know where each tool call in a Claude Managed Agents session (beta) stands? The session's own events hold that information, so a client can rebuild per-call state from them. A lost stream connection is recovered from the same record. This is the approach of the reference custom tool loop, Anthropic's client loop for answering custom tool calls, whereas the simpler streaming loop handles neither case. Recovery re-executes any tool interrupted by the crash, which means tools must tolerate repeats.